**Q: What should `messages` look like once a turn that paused a few times finally reaches `end_turn`?**

It should hold one `assistant` message for the whole turn. With Resumable Messages (Claude API beta, header `resumption-2026-10-08`), the complete blocks of every response in the turn accumulate in a single message, and the final response's `content` goes there too. After that, add the next `user` message and send the request without a resumption token, since the turn that the token continued is finished. The exception is the rare `schema_enforcement_failed` case, where you discard the response and don't run its tool calls. In Python, where `blocks` holds the earlier complete blocks and `final` is the last response:

```python
messages = [
    {"role": "user", "content": "Write a long guide to regular expressions."},
    {"role": "assistant", "content": blocks + final.content},
    {"role": "user", "content": "Now list ten practice exercises."},
]
```